**Q: I marked a connector tool as Needs approval, yet Claude Code used it in auto mode without checking with me. Shouldn't that setting force a prompt?**

Not in auto mode, the permission mode where a classifier model reviews actions instead of you. There, Claude can use a connector tool without asking even when the tool is set to **Needs approval**.

For cloud sessions that you start, there is a different setting. Open your connector settings at https://claude.ai/customize/connectors and set the tool to **Always ask**, if that option is available to you. Claude then asks before using the tool in those cloud sessions.